Asked to build a dashboard for an AI report-writing trial at a drug company, a data analyst needs to know which numbers show whether people use the tool, whether it saves time, and whether its output is good. Anthropic's "Enterprise AI Transformation Guide for Life Sciences" supplies examples for each. Adoption metrics track how many people use the tools and how often, including daily active users, feature use and session frequency across teams. Efficiency measures document time saved and productivity gains, such as cutting report preparation from weeks to hours. Quality metrics confirm outputs meet the organization's standards through measures like accuracy in data extraction, error rates and first-pass approval rates. These are three of the five dimensions the guide lists for pilot success.